An experiment worth running on a Claude Fable 5.2 harness is to stop reporting the task's token allowance and the remaining balance, then compare cost and quality. How much this model spends shifts with the size of the allowance it sees. In Anthropic's coding tests at `high` and `xhigh` effort, taking away a large one reduced cost with equivalent performance. What was tested is a token budget shown in the prompt, so the finding says nothing about the API's task budgets beta feature.